Oscar's writing assistant has a Stop button. A user pressed it with more messages lined up and was surprised when the agent went on to handle them, because the interface gave no hint that anything remained.

In version 0.3.205 of the Claude Agent SDK for TypeScript, interrupt control responses began including `still_queued`, the UUIDs of queued async messages that will still run, and `Query.interrupt()` began returning the typed receipt. `system/init` also began advertising an `interrupt_receipt_v1` capability for feature detection. Oscar can check for that capability in `system/init`, then read `still_queued` from the receipt after an interrupt and show which messages remain. To cancel those as well, version 0.3.219 added an opt-in `cancel_queued` to the interrupt control request (capability `interrupt_cancel_queued_v1`), which cancels queued and pending-dispatch messages alongside the abort.